**Troubleshooting citations in the Claude API**

Citations attach quotes from your documents to Claude's answers. They are enabled with `"citations": {"enabled": True}` on a document block, the part of a message that carries a PDF or plain text.

**The API returns an error after you add a second document.**
Check whether every document block has the field. Citations are set per block, with no switch for the request as a whole, and a mix of enabled and non-enabled blocks causes an error. Add the field to each one.

**Claude answers questions about a PDF but never cites it.**
The PDF may be a scan. A signed lease scanned from paper, with no text in the file, is something Claude can answer questions about but can't quote, even though citations are enabled. Those answers have nothing to check them against.

**A picture in the PDF or a phrase in the title is never quoted.**
Only text in the document's `source` can be cited. Images are excluded, including those embedded in a PDF. The `title` field is excluded too, although Claude does read it.

**The answer and its quote disagree.**
Suppose Claude writes "You can return an opened blender within 30 days," while the citation's `cited_text` reads "Opened blenders can be returned within 15 days." The quote is the reliable part, because the API copies `cited_text` directly from your document. Claude's own wording beside it can still misstate the policy, and here the 30-day figure is the mistake. A citation guarantees that the quote is real, so compare the two before relying on the answer.